The head of a customer support center has a tested agent, and two questions remain: how to decide on launch, and what happens to it afterward. The last two phases of the five-phase playbook from Anthropic's forward deployed engineering (FDE) team answer them. As described in "How Anthropic's engineers turn ideas into AI agents" (December 7, 2026), Phase 4, Go live, makes the go/no-go decision based on the evidence and finalizes go-live sign-off. Phase 5, Sustain, follows with three activities. The organization rolls the agent out, reduces human review as the agent earns trust, and names an owner who keeps measuring it. For the support center, review by people tapers as trust builds, and a named person stays responsible for measurement after launch.